The Agent SDK and Managed Agents, two of the three paths on which the anthropics/commerce-agents shopping and merchant agents run, compact long sessions themselves. The repository's deployment guide therefore says they need no `clear_tool_results_above_tokens` setting. That field turns on the API's server-side clearing of old tool results and is meant for the third path, the Messages API runtimes, on the Claude 5.5 models.